At least 60% adoption across the organization was the target set for one financial services company's Claude deployment. To work toward it, the team built a phased plan covering December to April, with training delivered in tiers and specific adoption targets. The 60% figure was an aim rather than a reported result. Anthropic's case study attributes this rollout plan to IG Group, the online trading company.